**Following background multiagent work in Managed Agents**

To track progress after a Claude Managed Agents agent hands a large job to a dynamic workflow, a program it writes to run many agents in the background, watch the session's event stream, where the run's events are delivered. For a closer look at what an individual agent is doing, use its session thread: every agent in a workflow run has one, and it can be listed, read and streamed. This applies to the Managed Agents beta with the `multiagent_20261001` type, which Amazon Bedrock doesn't accept.